`ant apply` syncs definition files to Claude Managed Agents (beta). The command belongs to the Anthropic CLI, `ant`, and the files it works on describe agents and environments and are kept under version control. Anthropic recommends this file-based workflow for provisioning both kinds of resource. Creating them in code, as with `client.beta().agents().create` in the Java SDK, remains available for cases where provisioning has to be programmatic.